A fundraising draft is easier to check when it shows where its information came from and admits what it lacks. That is the kind of draft Claude returns once someone at a nonprofit explains the job and provides the organization's own documents: sources are cited, and missing pieces are called out. Nothing is meant to go out unread, so the person reviews the work before putting it to use. This division of labor is how the fundraising skills in the Claude for Nonprofits plugin for Claude Cowork operate.